**Q: Finished the Code with Claude "Agents that remember" workshop. What next, and where are the docs?**

A: The workshop's take-home exercise is to point the same setup at your own domain. Create a memory store, which is a persistent filesystem that an agent reads and writes across sessions, and attach it to your own Claude Managed Agent. Then run Dreaming, the batch job that distills past transcripts into a new store, over your last week of sessions. The workshop links two documentation pages:

- Memory stores: https://platform.claude.com/docs/en/managed-agents/memory
- Dreaming: https://platform.claude.com/docs/en/managed-agents/dreaming

The workshop material in anthropics/cwc-workshops, from Code with Claude 2026, is sample code that is not maintained and does not accept contributions.